**Ten tool calls at about a tenth of the tokens**

On the Claude API, making 10 direct tool calls uses around 10 times as many tokens as making those calls from a script that returns a summary. Three effects produce the gap. The calls run within a single code execution and do not each need a model turn. Intermediate work such as filtering and aggregating happens in code at no cost in model tokens. Raw tool results never reach Claude's context, which receives just the script's final output. The feature behind this is programmatic tool calling, built on the code execution tool, `code_execution_20260120` or later.